# From QC run to cell types: the sequence of work

The single-cell-rna-qc skill in the bio-research plugin of Anthropic's knowledge-work-plugins repository covers quality control (QC) of single-cell RNA-seq data and then lists the typical analysis steps that follow.

**Stage 1: run QC.** The standard pipeline is one command:

```bash
python3 scripts/qc_analysis.py input.h5ad
```

It writes `<input_basename>_filtered.h5ad`, a filtered dataset ready for downstream analysis, along with plots.

**Stage 2: inspect the plots.** Reviewing the before and after visualizations is something the skill says Claude should always do. The purpose is to confirm that the filtering makes biological sense. The files include `qc_metrics_before_filtering.png` and `qc_metrics_after_filtering.png`.

**Stage 3: repeat if needed.** A particular experiment or tissue type may call for different QC parameters, so the skill recommends iterating when that is the case. Options such as `--mad-counts`, `--mad-genes`, `--mad-mt`, `--mt-threshold` and `--min-cells` change the filtering thresholds.

**Stage 4: move downstream.** The skill lists five typical steps after QC, in this order:

1. Ambient RNA correction, for which it names SoupX and CellBender.
2. Doublet detection, for which it names scDblFinder.
3. Normalization, where it mentions log-normalization and scran.
4. Feature selection and dimensionality reduction.
5. Clustering and cell type annotation.

Named tools or methods accompany only the first three of these steps. The last two are listed without any.